The developer of a tabletop game-master bot runs many test campaigns and assumes that each conversation vanishes when the test ends. While writing a cleanup checklist, she asks what actually remains afterward.

In Claude Managed Agents (beta), sessions are stateful resources, and their transcripts persist until you delete them. Her test campaigns stay stored until she removes them, so deletion belongs on the checklist as an explicit step.

The feature's status under Zero Data Retention (ZDR) matches this. Claude Managed Agents is not eligible for ZDR, with one exception: self-hosted Managed Agents under Legacy ZDR. Unless her deployment falls under that exception, she should treat it as outside ZDR and plan to delete the session transcripts that she no longer wants.